People who are starting with Claude Cowork need somewhere to keep learning after launch. Claude Academy's advice to rollout teams is to use the launch announcement for this purpose by including a catalog of learning material that colleagues can work through at their own pace and on their own schedule. That catalog lists the Anthropic courses.